**When a newly picked organization comes into existence**

A Claude Platform company that chooses a new organization during setup usually sees it created as the terms are accepted. For any organization, the condition for using the feature is the same: it must be linked to the company, and the company can't reverse that link on its own afterward. The creating and the linking both happen in the Verification Portal, Anthropic's site for applying to programs, during setup of Enterprise Frontier Safeguards (EFS), which is in beta.